**`retry-after`: the wait for any plugin `429`**

The `retry-after` header on a `429 Too Many Requests` response states how many seconds to wait. In the Claude Enterprise Plugins API, waiting that long and then retrying is the response to every `429`, whichever of these caused it:

* A rate limit was exceeded.
* The service briefly had no capacity for another upload, served-version change, or validation.
* For an upload, the organization exceeded its content-scan rate.